Anthropic's forward deployed engineers say that during hillclimbing, the repeated refinement of an agent against its evals, they often fix the ground-truth labels as well as the agent. They recommend shipping versioned releases to record which version produced which result. Each round runs every case along with the graders, and long agent runs can add up in cost quickly, so teams may set a budget and a stop rule before starting. A smaller subset of cases can serve for quick checks outside the hillclimb loop, with full runs saved for changes worth confirming.